**Tracing a Managed Agents permission decision back to its policy**

To see which policy led to a tool call's `evaluated_permission` in Claude Managed Agents (beta), read the event's `evaluation` object. A per-invocation judgement by the server has type `auto`, while `always_allow` pairs with the decision `allow` and `always_ask` pairs with `ask`.

```json
{"evaluated_permission": "ask", "evaluation": {"type": "always_ask"}}
```

A custom tool call (`agent.custom_tool_use`) can have no `evaluation` for two reasons. Either it has no `evaluated_permission` at all, or it has `deny` because the refusal came before any `permission_policy` applied, as when the tool was removed from the session.